A piano tuner likes long, thorough emails and usually ends them by suggesting "Tuesday morning" from memory. Last week that morning was already taken, and he had to write again to apologize and reschedule.

Two rules in the speed-to-lead skill, part of Anthropic's Small Business plugin, address both habits whenever Claude drafts a reply to a new lead.

The first is length. Every reply stays under 100 words, because prospects are contacting competitors in the same sitting.

The second is "Real times only." Claude is told to read the calendar and offer only slots that are actually open. The skill explains that an offered slot that turns out to be taken costs a second exchange at the exact moment speed mattered. For the tuner, that means a short reply whose proposed times come from his calendar and not from recollection.